**My Claude Code status bar vanished when it asked me to approve something, then came back. Bug in my script?**

That's expected behavior. Claude Code temporarily hides the status line, the customizable bar that displays your script's output, during certain UI interactions. Permission prompts are one of them and the help menu is another, and those two are examples rather than a complete list. The hiding is temporary, which matches what you saw: the bar went away while the approval prompt was on screen and returned afterward. A disappearance of that kind doesn't call for a change to your script or to the `statusLine` field in your settings.